Every time Dev drafts a promotion for his family's bike shop, he explains the same things again: which green the logo uses, how casual the wording should be, what the return policy says.

The Migma plugin for Claude, an email marketing tool, removes that repetition in two ways. First, it reads the company's website and builds what Migma calls Brand DNA: the logo, colors, fonts and tone of voice. Second, the user can save facts that last, such as products, offers and policies. Each new email then begins from that stored knowledge. Dev lets Migma read the shop's site, saves his product lines, the tune-up offer and the return policy, and no longer has to supply them from scratch for the next message.